**Three setups at my company: a Team plan on claude.ai, a company Claude Console org, and my personal Console login. Which one gets me the Admin API?**

The company's Claude Console organization is the one to use. The Admin API is available to two kinds of organization, Claude Console and Claude Enterprise. Organizations on the claude.ai Team plan don't have it, so that subscription won't help.

Your personal login doesn't qualify as it stands either, because an individual Claude Console account can't create an Admin API key. It would first need an organization, which you set up on the Organization settings page at `platform.claude.com/settings/organization`. Within the company's Console organization, only members with the admin role can provision a Console Admin API key.